**Q: Minimal Python code for image to Pydantic with LlamaIndex and Anthropic?**

This is the pattern from the Claude Cookbook's LlamaIndex multi-modal notebook of March 8, 2024. It assumes `ANTHROPIC_API_KEY` is set and three names already exist: `TickerList` (your Pydantic output class), `image_documents` (images loaded with `SimpleDirectoryReader`) and `prompt_template_str` (the prompt text).

```python
from llama_index.core.program import MultiModalLLMCompletionProgram
from llama_index.multi_modal_llms.anthropic import AnthropicMultiModal

anthropic_mm_llm = AnthropicMultiModal(max_tokens=300)

llm_program = MultiModalLLMCompletionProgram.from_defaults(
    output_cls=TickerList,
    image_documents=image_documents,
    prompt_template_str=prompt_template_str,
    multi_modal_llm=anthropic_mm_llm,
    verbose=True,
)

response = llm_program()
```

There are three steps: create the `AnthropicMultiModal` LLM, build the program with `from_defaults`, and call the program to get the result.